**Two exposures that egress rules miss**

Turning `javascript_exec` off doesn't rule out script execution in the page Claude has open, and network egress rules don't keep the browser host's files unread. Both gaps come from navigation to particular kinds of URL. Script runs in the current page by way of a `javascript:` URL, and host files become readable by way of a `file:` URL, whatever egress rules are in force. With Anthropic's browser toolset (beta, Python and TypeScript SDKs), closing them means refusing those schemes in your own driver.